# Design note: startup order and error boundaries in the Ruby MCP client

The Ruby client in the Model Context Protocol (MCP) "Build an MCP client" tutorial, docs version 2026-07-28, holds three resources: an MCP client, its transport to the server, and an Anthropic Ruby SDK client. `MCPClient#initialize` sets all three references to nil, and `dotenv` loads environment variables from `.env`. The Anthropic client is built on first use and then reused:

```ruby
def anthropic_client
  @anthropic_client ||= Anthropic::Client.new(api_key: ENV["ANTHROPIC_API_KEY"])
end
```

Startup follows a fixed order. Without an argument, the script prints "Usage: ruby client.rb <path_to_server_script>" and exits with status 1. With one, it connects to the server before it inspects the API key:

```ruby
begin
  client.connect_to_server(ARGV[0])

  api_key = ENV["ANTHROPIC_API_KEY"]
  if api_key.nil? || api_key.empty?
    puts <<~MESSAGE
      No ANTHROPIC_API_KEY found. To query these tools with Claude, set your API key:
        export ANTHROPIC_API_KEY=your-api-key-here
    MESSAGE
    exit
  end

  client.chat_loop
rescue => e
  puts "Error: #{e.message}"
  exit 1
ensure
  client.cleanup
end
```

Errors are caught at two levels. Inside `chat_loop`, which prints "Query: " and reads from `$stdin.gets`, each query has its own `rescue`, so a failed query reports its message and the conversation carries on. That loop ends only on end of input or on `quit`, compared without regard to case, and empty queries are passed over. The outer `rescue` covers everything else in the block, such as a failed connection, and it ends the program with status 1 after printing the message.

The `ensure` clause calls `cleanup`, whose body is `@transport&.close`. The `&.` operator suits the nil starting value, because the call is skipped when no transport was ever created.